**One of my deployment runs has `session_id: null`. Did the agent crash partway through?**

No, the session was never created. In Claude Managed Agents (beta), a deployment run records a scheduled deployment's attempt to start a session. A failed run has `session_id: null` and an `error` object whose `type` says why session creation was rejected, along with a `message`. Example types include `environment_archived_error`, `agent_archived_error` and `session_rate_limited_error`. The relevant part of a failed run looks like this:

```json
{
  "session_id": null,
  "error": {
    "type": "environment_archived_error",
    "message": "environment `env_01abc` is archived"
  }
}
```

Here the `type` identifies an archived environment, and the `message` names which one: `env_01abc`.